**Telling whether a vault is archived**

To find out whether a Managed Agents vault (the Claude API beta's credential store for agents) has been archived, look for either a date-time or null in one field. A date-time is the moment of archiving, while null means that the vault is not archived, which is the case in the response for a vault just created. That field of `BetaManagedAgentsVault` is `archived_at`. The object's two other time fields, `created_at` and `updated_at`, hold RFC 3339 timestamps like `2026-03-15T10:00:00Z`.